Shift+Enter and Ctrl+Shift shortcuts in Claude Code became available in more places with version 2.1.269, namely over SSH and in unrecognized terminals. One condition applies: the terminal has to respond when asked about its keyboard support. Terminals such as foot, and Alacritty from version 0.16 on, meet it because they answer the kitty keyboard query.